**We're an AWS shop, and I keep seeing two different identifiers for Claude Fable 5.2. Which is correct?**

Both are, because AWS offers two separate ways to reach Claude Fable 5.2:

| Route | How you name the model |
| --- | --- |
| Claude Platform on AWS | `claude-fable-5-2` |
| Amazon Bedrock | An inference profile ID, such as `global.anthropic.claude-fable-5-2` |

Claude Platform on AWS takes the same plain ID that the Claude API uses. Amazon Bedrock has two conditions of its own. It serves Claude Fable 5.2 on the `bedrock-runtime` endpoint only, and it needs an inference profile ID in place of the plain model ID. Decide which service your code calls, then use the identifier from that row.